**Q: If activation arrives later as a webhook, how does the Zoom plugin's example connect it back to the code that created the user? And what if the webhook never shows up?**

A: In the Zoom plugin's "User and Meeting Creation Chain" use case (Anthropic's knowledge-work-plugins repository), `createUserAndWait` creates the user and returns a promise. It stores that promise's `resolve` and `reject` functions, a timeout and the user in a `pendingUsers` Map keyed by user ID, where the webhook handler can find them:

```javascript
return new Promise((resolve, reject) => {
  const timeout = setTimeout(() => {
    pendingUsers.delete(user.id);
    reject(new Error(`User ${user.id} activation timeout`));
  }, 300000); // 5 minute timeout

  pendingUsers.set(user.id, { resolve, reject, timeout, user });
});
```

When no webhook fires within 5 minutes (300000 ms), the timeout removes the entry and rejects the promise with an activation-timeout error.